**`output_config: { format: { ... } }` as nested Ruby hashes**

In the Claude Ruby SDK, `output_config:` holds a `format` hash, which in turn holds `type: "json_schema"` and the `schema` itself. These three levels of plain hashes turn on structured outputs, so Claude's response follows the schema. No helper class is involved. The argument sits in `client.messages.create` next to `model:`, `max_tokens:` and `messages:`.

```ruby
client = Anthropic::Client.new

response = client.messages.create(
  model: Anthropic::Model::CLAUDE_OPUS_5_6,
  max_tokens: 1024,
  messages: [{ role: "user", content: "Extract the city: the order ships to Lisbon." }],
  output_config: {
    format: {
      type: "json_schema",
      schema: {
        type: "object",
        properties: { city: { type: "string" } },
        required: ["city"],
        additionalProperties: false
      }
    }
  }
)
```